**Two integrations, one budget of 600 requests per minute**

If one job calls the Claude Compliance API with a Compliance Access Key while another uses a linked organization's Admin API key, both draw on the same 600 requests per minute, whichever `/v1/compliance/*` endpoints they call. The budget belongs to the parent organization. Where no parent exists, as with a standalone Claude Console organization, the organization itself holds the 600 requests and its Admin API keys share them. Raising the number requires your Anthropic representative. Requests beyond this shared limit fail with status 429 and type `rate_limit_error`.